"AI handles scale, humans handle depth" is how the project team summed up the hybrid model that it treated as its design principle from day one at Wondr Health. The aim is to take repetitive onboarding questions off human coaches so that they are free for conversations needing a person, while their clinical judgment, empathy, and expertise stay at the program's core. The AI half of that hybrid is Wonda, a coaching layer built on Claude with Blank Metal to extend Wondr's coaches rather than replace them.